**Waiting for Anthropic to approve an EFS user profile**

Onboarding an end customer to Enterprise Frontier Safeguards (EFS) on Amazon Bedrock pauses once the user profile, the record identifying that customer to Anthropic, has been created. Anthropic has to approve it before the platform moves on. To see whether that has happened, fetch the profile by its `uprof_` ID, shown here in the Anthropic Python SDK:

```python
client = anthropic.Anthropic()

profile = client.user_profiles.retrieve("uprof_011CZkZCu8hGbp5mYRQgUmz9")
print(profile.programs)
```

The value to look for is `active`, in the field `programs.efs.status` (`Programs.Efs.Status` for C# and Go).